`<use_parallel_tool_calls>` tags wrap the stronger system prompt for the Claude API, meant for cases where default prompting yields too few parallel tool calls (several tool requests in one response). It asks Claude to prioritize parallel calls and to invoke all relevant tools at once for independent operations. Targeted prompting raises the likelihood of parallel calls for all models.

```text
<use_parallel_tool_calls>
For maximum efficiency, whenever you perform multiple independent operations, invoke all relevant tools simultaneously rather than sequentially. Prioritize calling tools in parallel whenever possible. For example, when reading 3 files, run 3 tool calls in parallel to read all 3 files into context at the same time. When running multiple read-only commands like `ls` or `list_dir`, always run all of the commands in parallel. Err on the side of maximizing parallel tool calls rather than running too many tools sequentially.
</use_parallel_tool_calls>
```